**Choosing a multi-step slash command design**

To walk a user through ordered steps, a Claude Code slash command author can use a sequential workflow; to keep state between invocations, a state-carrying workflow; to adapt to conditions, conditional workflow branching. For combining separate commands, the options include command chaining, where commands are designed to work together, and the pipeline pattern, where one command processes earlier commands' output. The first three are multi-step command patterns and the last two are composition patterns, as laid out in `advanced-workflows.md` from the plugin-dev plugin's command-development skill in Anthropic's claude-plugins-official repository.